An esports match-analysis service alerts its on-call engineer whenever Claude's scripts time out. The alert watches only for `execution_time_exceeded`. One night several slow Python runs stop early and nobody is paged.

The Claude API code execution tool has two distinct timeout signals, and the alert covers just one. In programmatic tool calling, where code in the sandbox calls the request's other tools, each Python cell is limited to 90 seconds of wall-clock time. A cell that goes over comes back as a normal code execution result. Its `return_code` is non-zero, and its output contains a `detection_timeout` status message.

The `execution_time_exceeded` error code is separate. The API returns it when a whole tool call exceeds the maximum execution time. To catch both cases, the engineer keeps the existing check and adds one that inspects ordinary results for a non-zero `return_code` together with `detection_timeout`.